**Quick one: which flag skips the y/n prompt in `ant apply`? My Jenkins job has no TTY to type into.**

Use `--yes`. The `ant apply` command in Anthropic's `ant` CLI creates and updates Claude API resources such as agents and deployments from files. In an interactive terminal it shows a plan and waits for approval. A CI job has no terminal, so the command prints the plan and stops with this message:

```text
cannot ask for confirmation without a terminal; re-run with --yes to apply, or --dry-run to see the plan only
```

Passing `--yes` applies the plan without asking, and it's required for any apply that runs without a terminal. Choose `--dry-run` instead when the job should only display the plan.

```bash
ant apply --yes .
```